**Q: Our org has a bunch of design systems in the standalone Claude Design site. Do we have to move them one at a time?**

No, a single migration covers them. On the Artifacts page in Claude, click "Migrate team design systems." That one migration brings over every design system in your organization. The originals stay unchanged in the standalone version at claude.ai/design until it closes. Anthropic announced on October 8, 2026 that the standalone Claude Design site is being folded into Claude and stays open until December 14, and it advised migrating design systems right away. Anthropic also published a migration guide with more information.